Before a tool on a Model Context Protocol (MCP) server carries out a file operation, it should confirm that the path is inside the server's roots, the local locations it was granted. This applies to any tool that accesses files or directories, including a video conversion tool that takes a file path. The MCP SDK will not run the check for the developer, so each such tool begins by calling the developer's own helper function, typically something like `is_path_allowed()`.